A small coding task does not call for several agents or a repeating loop, and certain work can run on a cheaper, faster model. Matching the Claude Code primitive (a building block such as `/goal` or `/loop`) and the model to the job is therefore a way to keep token usage in check. Delba de Oliveira and Michael Segner give this recommendation in their June 30, 2026 Claude Code article, "Loop engineering: Getting started with loops."